**`otlpProtocol` set to `grpc` in the Claude tab**

`otlpProtocol` with the value `grpc` asks Claude Desktop on third-party (3P) to export telemetry over gRPC, but sessions in the Claude tab use `http/protobuf` instead in two cases. The first is Windows. The second is any other platform where the Claude Code engine is given an HTTP proxy, whether from the operating system's proxy settings, a pinned proxy, or `HTTPS_PROXY`/`HTTP_PROXY` in a Claude Code settings file. Outside these cases, Claude tab sessions export over the configured protocol. The fallback changes only the protocol, so the data still goes to `otlpEndpoint`.